**Which inference geo does an Anthropic workspace use when a request doesn't specify one? How do I see it in Terraform?**

Read `data_residency.default_inference_geo` from the `anthropic_beta_workspace` data source in the Anthropic Terraform provider. That string is the workspace's default inference geo, the one applied whenever a request leaves the parameter out. It has two available values, "global" and "us". The attribute is read-only in the data source, and it sits beside `allowed_inference_geos`, which lists the geo values that are permitted at all.

```hcl
variable "workspace_id" {
  type = string
}

data "anthropic_beta_workspace" "this" {
  workspace_id = var.workspace_id
}

output "default_geo" {
  value = data.anthropic_beta_workspace.this.data_residency.default_inference_geo
}
```